**Won't the Claude Code engine on the remote host just update itself in the background? I was about to set an environment variable on every server to stop it.**

Claude Desktop already handles that. In SSH remote sessions with the offline installer for Claude Desktop on third-party (3P), the app starts the Claude Code engine on the host with `DISABLE_AUTOUPDATER` set to `1`, which turns off the engine's background updates. The engine's version is instead determined by the Claude Desktop version, as is the version of the remote server, the other program placed on the host. If you also have `disableAutoUpdates` set for Claude Desktop, both programs change on your hosts only when you distribute a new installer.